Ben maintains a chat bot that posts a confirmation whenever an automation account's permissions change. He has been echoing back the role he requested, and would rather report what the server returned.

The Claude API's Update Service Account Workspace Member endpoint answers a successful call with status 200 and a `ServiceAccountWorkspaceMember` object. The example response, with placeholder IDs, looks like this:

```json
{
  "created_by_actor_id": "created_by_actor_id",
  "implicit": true,
  "service_account_id": "service_account_id",
  "type": "service_account_workspace_member",
  "workspace_id": "workspace_id",
  "workspace_role": "workspace_admin"
}
```

Six fields appear: `created_by_actor_id`, the boolean `implicit`, `service_account_id`, `type`, `workspace_id` and `workspace_role`. After his `POST` to `/v1/organizations/workspaces/{workspace_id}/service_accounts/{service_account_id}`, Ben builds the confirmation from the returned `service_account_id`, `workspace_id` and `workspace_role`.